Three pieces of information can travel with a file uploaded through the Anthropic Java SDK: its content, its name and its content type. One builder collects them through `.value(...)`, `.filename(...)` and `.contentType(...)`, and the built object goes into the `file(...)` method of the `FileUploadParams` builder. That builder belongs to `MultipartField` in the package `com.anthropic.core`.

```java
MultipartField<InputStream> field = MultipartField.<InputStream>builder()
    .value(Files.newInputStream(Paths.get("/path/to/notes.txt")))
    .filename("notes.txt")
    .contentType("text/plain")
    .build();

FileUploadParams params = FileUploadParams.builder().file(field).build();
```